Mei's error handler for an education company's admin tool prints only the HTTP status. A request to take a service account out of a workspace has just failed with 403, and she can't tell from the number alone which error she hit.

The detail is in the response body. The Claude API's Remove Workspace From Service Account endpoint (`DELETE /v1/organizations/service_accounts/{service_account_id}/workspaces/{workspace_id}`) can return the error code `sandbox_egress_restricted` with HTTP status 403, and that code appears as the value of `error.details.error_code`. Mei should have her handler read that field and log it next to the status.

The handler should not assume that this is the only possible failure. Like any method, the endpoint can also return the Claude API's general HTTP errors, and it returns 400 for an archived workspace.